**`client.Beta.Messages.NewToolRunner`**

`client.Beta.Messages.NewToolRunner` creates the beta tool runner of the Anthropic Go SDK, the object that handles Claude's tool use loop automatically. It accepts a `[]anthropic.BetaTool` slice and an `anthropic.BetaToolRunnerParams` value. Inside the params, `BetaMessageNewParams` holds the model, token limit and messages, and `MaxIterations` sits beside it. In this example, `weatherTool` was created with `toolrunner.NewBetaToolFromJSONSchema`.

```go
runner := client.Beta.Messages.NewToolRunner(
    []anthropic.BetaTool{weatherTool},
    anthropic.BetaToolRunnerParams{
        BetaMessageNewParams: anthropic.BetaMessageNewParams{
            Model:     "claude-opus-5-6",
            MaxTokens: 16000,
            Messages: []anthropic.BetaMessageParam{
                anthropic.NewBetaUserMessage(anthropic.NewBetaTextBlock("What's the weather in Paris?")),
            },
        },
        MaxIterations: 5,
    },
)
```